**Initial scan window: 30 days, right?**

*A teammate wrote "first risk detection check covers the past 30 days" in our runbook for self-hosted Claude Managed Agents. I'm about to approve the change. Correct?*

Not quite; fix the number before approving. The first risk detection check in self-hosted Claude Managed Agents reviews sessions from the last 28 days, not 30. That 28-day window applies to the first check. Your runbook should describe the later behavior separately: after the first check, a daily check reviews new and changed sessions since the last check. A corrected line could read: "The first check reviews sessions from the last 28 days, and daily checks then review new and changed sessions."